Makebox Ghl is the connector included in Lead Follow-Up for GoHighLevel, MakeBox's plugin in the Claude marketplace. It connects to `mcp.makebox.ai`. The plugin's listing shows Makebox Ghl under what is included, together with the plugin's six skills for working with leads and other parts of GoHighLevel.